Ongoing work that spans several cloud sessions running in parallel, with Claude coordinating between them, has a name in Claude Code: a project. The Projects feature is distinct from a cloud scheduled task, the research preview feature once called a routine, which packages a prompt, repositories, and connectors once and runs them automatically. The two connect, since scheduled tasks can be created from a project.